**Q: What biology and chemistry work does Anthropic pitch Claude's scientist plan for?**

Anthropic lists one use in each area for the Claude Team plan for scientists. In biology, it describes end-to-end analysis of molecular datasets such as scRNA, WGS, ATAC and MS-Spec, going from raw feature counts to biologically resolved results, with Claude scaling the analysis and fitting quantitative models on demand. In chemistry, it describes planning a synthesis route for a target. You run retrosynthesis on a drawn structure or on SMILES, a text notation for molecules. Each route is then reviewed for protecting-group strategy, selectivity and step order, ending on a path that starts from in-stock materials.